# One bid, two readers: the comparison and the quote line

The supplier-bid contract belongs to Anthropic's claude-for-manufacturing plugin in the claude-plugins-official repository. It states missing-data behavior separately for two consumers: step 12 of `supplier-quote-request`, where bids are compared, and `quote-build`, which handles a quote's outside-processing line. Two bid fields have a rule on both sides, and each skill tests them against a different reference.

| Field | `supplier-quote-request` comparison | `quote-build` line |
|---|---|---|
| `moq` (minimum order quantity) | It is tested against each break's quantity, and the flag goes on that break. | It is tested against the quote's quantity, and the flag goes on the line. |
| `validity_until` | It is tested against today. An earlier date flags the bid expired. | It is tested against the quote's date. An earlier date flags the price expired on the internal sheet. |

For `moq`, the reason is identical in both places. When the minimum is above the quantity in question, the quoted price does not buy that quantity. A break is one quoted quantity with its price, so the comparison places the warning on the affected break, while `quote-build` places it on the line.

For `validity_until`, the comparison adds a consequence. An expired bid stays visible, but it is not recommended until the supplier restates it.

The two skills also see a bid at different stages. The comparison shows bids before the buyer decides, and the selection record is written afterward, when the buyer says which bid they chose. `quote-build` looks for that record. Without one, it describes the bid as *a supplier quote, not awarded*, adds the bid's date, and does not label it sourced.